**Q: For demo material in the claude-for-financial-advisors repo, a real statement should be fine as long as I black out the names and account numbers, yes?**

No. One of the design rules in the contributing guide for Anthropic's Claude for Financial Advisors plugin is "No client data in the repo," and redaction does not create an exception. The rule reads: "Never paste real statements, holdings, names, or account numbers, even redacted." Demo material must be clearly fictional, so make up the statement from scratch. The README describes the plugin the same way: it holds no client data, and Claude pulls what it needs from connected third-party systems when an advisor runs a skill.